**I thought Anthropic federation rules could only look at the subject. Is there anything else in GitHub's token to filter on?**

Yes, there are several other claims. Alongside `iss`, `sub` and `aud`, a GitHub Actions identity token carries claims that describe the workflow run, for example:

```json
{
  "repository": "your-org/your-repo",
  "repository_owner": "your-org",
  "ref": "refs/heads/main",
  "sha": "abc123...",
  "workflow": "CI",
  "actor": "octocat",
  "event_name": "push"
}
```

In Workload Identity Federation for the Claude API, the federation rule matches against these claims to determine which runs can authenticate. Such constraints go in the `claims` object inside the rule's `match`. For instance, `"claims": {"repository_owner": "your-org"}` ties the rule to one repository owner, and `claims.ref` constrains the Git ref.